MakeBox for Etsy is a plugin listed in the Claude plugin marketplace on claude.com. It is built for people who sell on Etsy, and its listing names four areas of work: Etsy SEO (search engine optimization), listing creation, keyword research and shop management. The marketplace entry is found at https://claude.com/marketplace/plugins/makebox-for-etsy.